Claude Desktop handles installation of an endpoint detection and response (EDR) sensor in the local Claude Cowork virtual machine (VM), a beta capability for Team and Enterprise plans. Every time the VM starts, the app copies the vendor's sensor package into it and checks the package signature against the approved key of the vendor the admin named. When the signature is valid, Claude runs the vendor's install script inside the VM, at most once per VM start. Nothing is installed if the setting isn't set.